Thousands of short customer messages reach Fatima's delivery app every hour, and each needs a category while the customer is still on the screen. Speed matters most to her.

Among the values of the `model` parameter in the Claude Messages API, `claude-haiku-5-5` is the fastest model for high-volume, real-time tasks, which matches her workload. She sets it in the body of `POST /v1/messages`, beside `max_tokens` and `messages`. An older service on her team has `claude-haiku-4-5` in its configuration, and another has `claude-haiku-4-5-20251001`. Both of those Haiku values are also accepted for `model`.

```json
{
  "model": "claude-haiku-5-5",
  "max_tokens": 50,
  "messages": [{"role": "user", "content": "Categorize: my parcel is late."}]
}
```